**Q: Am I right that the BoldTrail BackOffice plugin for Claude is only an e-signature tool?**

No, e-signature is just one of its uses. According to its listing in the Claude marketplace, the BoldTrail BackOffice plugin is used to track real estate transactions, to send documents for e-signature, and to keep checklists and commissions moving. The listing says this work happens through the connected BoldTrail BackOffice integration. The tool names reflect that range: `create_transaction` concerns transactions, `create_signature_package` concerns signing, `add_transaction_checklist` concerns checklists, and `apply_commission_plan` concerns commissions.